Three testers on Samuel's team at a grocery retailer write up their results in three different formats, and one regularly leaves out who reviewed the work. Samuel wants a single outline for everyone.

The audit-support skill in Anthropic's finance plugin (knowledge-work-plugins repository) provides one for the workpaper, the written record of a SOX control test. It says every control test should be documented in five parts. Control identification says which control is tested. Test design says how it will be tested. Test execution records what was examined and found. The conclusion gives the overall assessment. Sign-off carries the tester's name and date and the reviewer's name and date.

A template with those five headings closes the gap Samuel noticed, since sign-off requires both names. The skill notes that it assists with SOX workflows but does not provide audit or legal advice.